Claude Managed Agents sets its own security boundary by splitting the agent into two places. The agent loop runs on Anthropic's servers, while the agent's tool calls execute in a separate sandbox. With a self-hosted environment, the user is the one who runs that sandbox. The OpenShell demo in anthropics/claude-quickstarts builds on this split: it uses NVIDIA OpenShell to add another layer of control to the sandbox that the user operates.